A product manager answers "user data" when asked what her feature touches, and the privacy reviewer sends the draft back asking for detail. She wants to know what level of detail is expected. The default Privacy Impact Assessment template in the pia-generation skill of Anthropic's privacy-legal plugin spells it out in its first three sections. The description of processing names specific fields, not "user data", plus the data subjects, the purpose and whether collection is new. The lawful-basis table gives a basis for each purpose; for legitimate interest (LI) the notes hold a balancing test summary, and for consent they say how it was obtained. The data flow section covers collection, storage (system, region, encryption), access, sharing, and retention with its deletion mechanism. Sharing entries name the third parties, the purpose and which DPA governs the arrangement.